A solo attorney has promised a restaurant owner a written opinion on a proposed name by Friday. He needs more than a list of similar marks: he wants a document that he can revise in his own words, with a risk rating and supporting references.

According to the Claude marketplace listing for Haloo Trademark Clearance, every search produces two things. The first is a ranked retrieval set, the marks that the search found, with conflict scores. The second is an editable clearance memorandum. That memorandum contains a stoplight risk assessment, key citations, and jurisdiction-specific legal analysis. Because it is editable, the attorney can rework it before sending anything to his client. Haloo's listing says both outputs come with every search, so he starts by asking Claude to run a clearance search on the restaurant's name.